A telecom support team wants to move its Claude API chatbot to a newer model. To build a test set quickly, they saved the current model's replies as the correct answers. The newer model scored lower, and the upgrade was shelved.

The eval produced that result by design. Gold answers, the references that outputs are scored against, do the most damage in a migration when they come from a model. Gold derived from the incumbent makes the incumbent look best by construction, and it penalises the successor for every stylistic difference.

The rule is firm: never use model A's outputs as gold when the question is A versus B. Since the team's question is exactly current model versus newer model, the saved replies cannot serve as the answer key, and the comparison has to be redone without them as gold.